A BUY, HOLD or SELL rating, a price target with its percentage upside, key catalysts and key risks are the four items expected at the close of the valuation pages in the drafted research report, which is staged for human sign-off like every output of Anthropic's financial-services repository. Their text is carried over from the valuation analysis written in Task 3, converted from markdown into Word paragraphs. Task 5 of the initiating-coverage skill places them under the heading Price Target and Recommendation.